# Elicitation in MCP: form mode and URL mode

In the Model Context Protocol (MCP) specification, version 2026-07-28, elicitation is how a server asks the user for additional information through the client. The server sends an `elicitation/create` request, and its parameters take one of two shapes.

The first shape, `ElicitRequestFormParams`, gathers non-sensitive information through a form that the client shows. Two of its fields are mandatory: `message`, a string that tells the user what information is being requested, and `requestedSchema`, which describes the values to collect. A third field, `mode`, may be left out, and when it is present it can only be `"form"`. A minimal set of form parameters asks for one string:

```json
{
  "mode": "form",
  "message": "Please provide your GitHub username",
  "requestedSchema": {
    "type": "object",
    "properties": {
      "name": { "type": "string" }
    },
    "required": ["name"]
  }
}
```

The second shape, `ElicitRequestURLParams`, elicits information by way of a URL. It has three fields, and a server must supply all of them. The `mode` field holds `"url"`, the `url` field holds the address that the user should navigate to, and `message` explains why the interaction is needed.

The two shapes treat `mode` differently. Form parameters remain valid without it, while URL parameters have to declare it. The `message` string also does a different job in each: it describes the requested information in a form, and it gives the reason for the interaction when a URL is involved. Because form mode is meant only for non-sensitive information, a request for something like an API key follows the URL shape.